A packaging line stops mid-shift. The maintenance technician has a sensor export, a stack of repair notes, a few photos and a thick manual, and must decide where to look first. Diagnosing a breakdown is one of the processes in Claude for Manufacturing, the plugin Anthropic launched on November 12, 2026. The technician can have Claude read the sensor exports, repair notes, photos and manual. Claude then ranks the likely causes. That ranking is for the technician to check, and the technician decides on next steps. Anthropic's stated aim is that Claude carries the process to the point of review so the technician can focus on what to check first. The plugin doesn't operate equipment, so its part in a breakdown is reading the records and ordering the possible causes.